**Briefing: Canopy's Kanban Board Specification**

*Subject.* The board view required by the Canopy build plan (`prompts/canopy/BUILD_PLAN.md`), which describes a JIRA-like app. The file belongs to anthropics/riv2025-long-horizon-coding-agent-demo, an Anthropic repository on GitHub made for the AWS re:Invent 2025 demo and since archived.

*Layout.* Columns sit in a container that scrolls horizontally. Each is a fixed 300px wide, with 16px between columns. The defaults are "To Do", "In Progress", "In Review" and "Done", and every board can configure its own set.

*Column headers and actions.* A header gives the column's name and issue count. Where a work-in-progress (WIP) limit has been set, the header also shows an indicator that turns red when the limit is exceeded. Users can add an issue at the top or bottom, click to rename the column, set a WIP limit, clear done items by archiving them, or delete the column after a confirmation.

*Cards.* Each issue is drawn as a white card with 12px padding, an 8px border radius and a subtle shadow. It shows the type icon and issue key, a summary truncated at 2 lines, a story points badge if set, at most 3 labels, and a bottom row with the assignee avatar and due date. A click or the Enter key opens the issue, while Space selects it.

*Swimlanes.* These are horizontal groupings of cards, switched by a toggle offering None, Assignee and Epic. Each swimlane collapses or expands individually and shows an issue count, and there is an "Unassigned" or "No Epic" section.

*Other header controls.* The plan lists an active sprint selector for cases with multiple sprints, a filter dropdown (Assignee, Type, Priority, Label), board settings behind a gear icon and a fullscreen toggle.